The finance spreadsheet at a competitor-pricing tracker has a column for "cost of interrupted answers that we absorb." The developer added it on the assumption that when a retailer's credit dies mid-reply, the bill falls back on the app.

It doesn't. Under Claude Platform OAuth linked billing, a beta in which a customer's Claude organization pays for the app's Claude API requests, no one pays for a reply cut by `linked_organization_billing_unavailable`. The developer isn't charged for it, and neither is the retailer.

One exception matters for this product, because its requests use web search. If the request had already finished a step, such as Claude's turn before a web search, the customer pays for that finished step. A retailer can therefore see a charge on a request whose final answer never completed. The column can go, but support shouldn't promise that an interrupted request cost nothing.